Two days after asking her manufacturing company's planners for feedback on Claude, Ingrid has a leadership meeting. She wants to see early answers now and later sort the full set alongside her other figures.

With in-app surveys in Claude Enterprise, which members answer as a short card after a reply in the tool they're using, both are possible. Responses appear on the survey page as they arrive, so Ingrid can read what has come in before her meeting without waiting for the survey to finish. Admins can also export the responses to a spreadsheet, where she can sort and combine them with her own data once more planners have answered.